`.parse()` turns a `.with_streaming_response` response in the Anthropic Python SDK into the object that the method normally returns. Six other methods read the body as well: `.read()`, `.text()` and `.json()` take it all at once, while `.iter_bytes()`, `.iter_text()` and `.iter_lines()` deliver it in pieces. With `AsyncAnthropic`, the async client, open the response using `async with`, loop over the `iter_` methods using `async for`, and await the other four.

```python
from anthropic import Anthropic

client = Anthropic()

with client.messages.with_streaming_response.create(
    max_tokens=1024,
    messages=[{"role": "user", "content": "Hello, Claude"}],
    model="claude-opus-5-6",
) as response:
    message = response.parse()
    print(message.content)
```